**Naming a rejected API key and other Claude API failures in PHP**

A revoked API key produces an HTTP 401 from the Claude API, which the Anthropic PHP SDK represents as `AuthenticationException`. A 400 maps to `BadRequestException`, a 403 to `PermissionDeniedException`, a 404 to `NotFoundException`, a 422 to `UnprocessableEntityException` and a 429 to `RateLimitException`. Statuses from 500 upward map to `InternalServerException`, and network failures to `APIConnectionException`. Broader handling uses `APIException` or `APIStatusException`, the base classes. All of these names belong under one namespace:

```php
use Anthropic\Core\Exceptions\RateLimitException;
```